The prerequisites for letting end customers (a Claude Platform vendor's customers) apply to Anthropic for zero data retention (ZDR) number four:

- The organization serving end customers holds a Legacy ZDR arrangement.
- Anthropic has approved the vendor's company for Enterprise Frontier Safeguards.
- An organization exists that creates user profiles and links.
- An admin is available who can accept the terms in the Verification Portal.

A vendor missing the Legacy ZDR arrangement or a suitable organization asks its account team.